**The `thinking` request field in the Claude API**

`thinking` is the request field that configures Claude's thinking, the feature that lets Claude reason through a problem before it answers. A given value doesn't have one fixed effect, because each Claude model handles the values in its own way. Some models leave thinking off until a request sets `thinking`. A model that has only extended thinking, which is deprecated, rejects adaptive thinking with a 400 `invalid_request_error`:

```text
adaptive thinking is not supported on this model
```

Read `capabilities.thinking.types` from the Models API to learn which values a model accepts.